A courier service's host has a small disk, and its admin wants to know how the containers linking the dispatch MCP server to Claude restart, log and limit their privileges.

The reference compose file for MCP tunnels on Claude Platform (research preview) pins the `cloudflared` and `mcp-proxy` images by SHA-256 digest and gives both services identical settings:

```yaml
restart: unless-stopped
user: "65532:65532"
read_only: true
security_opt:
  - no-new-privileges:true
cap_drop:
  - ALL
stop_grace_period: 30s
logging:
  options:
    max-size: "10m"
    max-file: "3"
```

Both run as non-root on a read-only filesystem, with all Linux capabilities dropped, privilege escalation disabled and logs capped. The optional `hello-mcp` sample service is different: it uses the tag `python:3.13-slim` and sets only `restart: unless-stopped` from this list. The file is one reference approach, and adapting it to your organization's security requirements is your responsibility.